# Briefing: What the Website Auditor Plugin Does

Website Auditor is a plugin listed on the Claude marketplace, where it can be added to Claude. Its listing sums up its purpose in one line: "AI visibility + site audits: see if ChatGPT, Perplexity, Claude & Gemini recommend a website." AI visibility, in this sense, means how a website shows up in AI assistants and whether those assistants recommend it.

The plugin pairs two kinds of examination. One side checks and monitors a site's presence in four assistants: ChatGPT, Perplexity, Claude and Gemini. The other side is a standard technical audit, which covers four areas:

- SEO (search engine optimization)
- security headers
- broken links
- performance

According to its listing, Website Auditor returns four kinds of result. It gives an AI-visibility score, an account of what changed over time, comparisons with competitors, and specific fixes.

Anyone who wants to see a report before committing can do so without an API key. The tool `get_sample_audit` returns a complete sample report, and that report has the exact shape that a real audit returns. There is nothing to set up for the sample. Running an audit on one's own site is a different matter, because it needs a Website Auditor subscription, priced at $10/month.